"Start your free trial" beats "Submit" as a call to action because it is specific about what happens next. That comparison sits beside a related rule that calls to action should use action verbs, and six are named: "Get", "Start", "Download", "Join", "Try" and "See". Both rules are among the CTA principles in the content-creation skill, part of the marketing plugin in Anthropic's knowledge-work-plugins repository.